**"Where are the weak links" beyond nonprofit programs**

The prompt phrase "where are the weak links" works with Claude on any chain of cause and effect, not only on a nonprofit's theory of change. In chat, the phrase directs Claude to the arrows between steps and the assumptions under them. A policy argument is one place to use it, and a product strategy is another. It applies to anything where the steps sound right but haven't been pushed on.